**Can we block ultracode in Claude Code but keep dynamic workflows?**

*We set an effort cap, which I believed disabled ultracode. If not, which managed setting turns off only ultracode?*

None does. There's no managed setting that rules out ultracode alone. Wherever ultracode is available, a user can enable it with:

```
/effort ultracode
```

The effort cap doesn't disable it either. A cap lowers the effort level at which an ultracode session runs, while ultracode itself stays on.

What does remove ultracode is turning dynamic workflows off, for example with `"disableWorkflows": true` in managed settings. That takes away workflows (the scripts that orchestrate many subagents) and ultracode together, which isn't the split you were after.